`serde_json::Value` is the type in which a tool's input reaches `approve` and `run_custom_tool`, two functions the developer writes for a Rust loop over the server-sent events (SSE) of a Claude Managed Agents (beta) session. Each function receives the tool's name along with that input. The `serde_json` crate is added with `cargo add serde_json`. This closure from an Anthropic Rust SDK event loop calls `run_custom_tool` and passes the output to `send`, the loop's event-sending helper. `UserEvent` is an alias for `BetaManagedAgentsEventParams`.

```rust
let run = |id: &str, name: &str, input: &serde_json::Value| {
    let output: String = run_custom_tool(name, input);
    send(UserEvent::user_custom_tool_result(id, output))
};
```